The 30-day data retention requirement applies to Claude Opus 5.6 (`claude-opus-5-6`) unless an organization is eligible to use the model with zero data retention. The Claude API enforces it by returning a 400 error to any request that doesn't meet it. Two groups should check the model-specific data retention requirements before they use the model: organizations on zero data retention and those working through a cloud platform.